**I'm on Claude Models on Google Cloud (Anthropic managed) and was about to start the prebuilt worker from the `ant` CLI. Will that work for a self-hosted sandbox?**

That platform takes a different route. For Claude Managed Agents self-hosted sandboxes (beta) on Claude Models on Google Cloud (Anthropic managed), you write your own worker instead of running a prebuilt one, and it calls the Environments Work endpoints directly. The worker is the process that claims queued sessions and runs their tool calls.

It authenticates with Google Cloud credentials, since environment keys generated in the Claude Console don't work there. Grant its identity `roles/claude.user` on the project. Give it an ID that no other worker uses, and send that ID in the `Anthropic-Worker-ID` header each time it polls for work.